**Choosing whether Claude checks in before each new site**

Grace, a recruiter, has Claude scan several job boards. She wants to be asked before it acts on an unfamiliar one, while her coworker prefers fewer interruptions.

The permission setting in the message box handles both preferences by switching between Manual and Auto. Claude Desktop's built-in browser applies the same safeguards as Claude in Chrome, the extension that works in a person's own Chrome. With Manual, Claude asks before it first acts on a site, unless that site is already allowed, which suits Grace. With Auto, automated safety checks run ahead of most actions. Some high-risk sites are blocked as well.

If Grace's message box shows **Chat** and **Cowork**, she has the legacy interface. There she selects **Manually approve** for Manual, and her coworker selects **Automatically approve** for Auto.